**Q: Can I treat any activity in the `sessions` object as proof that the user had a session that day?**

No. In List User Activity (Claude Enterprise Analytics API), under the session rule introduced on November 20, 2026, skill and plugin use counted in `chat_cowork_unified_metrics.sessions` even on a day with no session. A session needed Claude to successfully run a Bash command, create a file, or edit a file in the chat on that UTC day.

Tool actions and file edits counted in `sessions` during the session. Their fields, `action_count` and `file_edit_count`, could come out higher or lower than under the previous rule. The change reached chats in Chat and Cowork unified gradually.